Platform availability for Claude Haiku 5.5 covers the Claude API, Amazon Bedrock, Amazon Bedrock (bedrock-runtime), Claude Models on Google Cloud (Google managed), Microsoft Foundry, Claude Platform on AWS, and Claude Models on Google Cloud (Anthropic managed). The model ID depends on where the request goes:

| Platform | Model ID |
| :---- | :---- |
| Amazon Bedrock | `anthropic.claude-haiku-5-5` |
| Amazon Bedrock (bedrock-runtime) | `global.anthropic.claude-haiku-5-5` |
| The other five platforms | `claude-haiku-5-5` |